`reply_mode` takes an object such as `{"type": "mention_only"}` in the Claude Tag API (beta, Claude Enterprise organizations only). Of its four modes, two have exceptions. Under `mention_only` (**Only when @-mentioned**), Claude can still reply with no mention in a thread it's already part of, and it replies to a person's messages in a code channel, a channel started from another channel. Under `thread` (**Start a thread session for every top-level message**), Claude starts a session in a thread under each new top-level message from a workspace member, but some messages don't start one.